**Diagnosing a rejected memory store call over raw HTTP**

When a hand-built request to `/v1/memory_stores` on the Claude API comes back with status `400`, one cause to check is the list of beta names it sent. Naming both the Managed Agents beta (`managed-agents-2026-04-01`) and the agent memory beta on the same request triggers that error, because the second takes the place of the first on those endpoints. Keeping only the memory value removes the conflict:

```http
anthropic-beta: agent-memory-2026-07-22
```

Requests issued through the Claude SDK don't hit this problem, as the SDK chooses the right header endpoint by endpoint.